**Adapting the quoting example when your search tool has another name**

*My retrieval tool is `kb_lookup`. Anthropic's quoting example for Claude Fable 5.1 shows web search lines. Keep them?*

No, change them. The example is an `<example>` block for the system prompt, with `<user>`, `<response>` and `<rationale>` tags, and its response begins with two placeholder lines:

```text
[web_search: Harbor Bridge closure Riverton Ledger]
[web_search: Harbor Bridge closure Coast Dispatch]
```

Put your tool's name in both:

```text
[kb_lookup: Harbor Bridge closure Riverton Ledger]
[kb_lookup: Harbor Bridge closure Coast Dispatch]
```

With your real tool named there, Claude Fable 5.1 reads the lines as templated tool output. The swap is meant to keep the model from taking them as literal text that it should write into its answers.